A fresh install of self-hosted Claude Managed Agents connects to no Model Context Protocol (MCP) servers at all, so saving the agent comes last when you add one. First the host goes into the settings file, next that change is applied, and only afterward is the server's URL put on the agent through the MCP connector and the agent saved. The reason for this sequence is the allowlist: the server reaches only listed hosts, and initially none are listed.